Decide who needs your Claude plugin before choosing how to send it out on a Team or Enterprise plan. If three named teammates need it and you don't want to wait for anyone's sign-off, use **Share**. If everyone in the organization might need it, use **Publish to org** instead, and expect to wait for an Owner's approval where the organization's **Publishing** setting is **Requires review**, unless you can approve member submissions yourself, in which case your plugin can skip review.